**The gap between removal and sign-in in Claude Code**

During a move to the Enterprise Admin Console, a computer can briefly run Claude Code with neither set of rules: the old managed settings are gone, and console settings begin only when the developer signs in. Sending the sign-in instructions immediately keeps that gap short. The removal starts with the pilot developers and covers whichever form of Claude Code managed settings was deployed, meaning the registry policy, the MDM profile, or `managed-settings.json` together with any drop-in files. The configuration profile for Claude Desktop is not removed.